`ffmpeg` converts the headerless raw files from the Zoom Meeting SDK on Linux into standard containers. The Linux reference in the partner-built Zoom plugin (`anthropics/knowledge-work-plugins`) shows YUV to MP4, PCM to WAV, and a combined MP4 that takes both raw inputs with their format flags:

```bash
# Convert YUV to MP4
ffmpeg -video_size 640x360 -pixel_format yuv420p -f rawvideo -i video.yuv -c:v libx264 output.mp4

# Convert PCM to WAV
ffmpeg -f s16le -ar 32000 -ac 1 -i audio.pcm output.wav

# Combine video + audio into MP4
ffmpeg -video_size 640x360 -pixel_format yuv420p -f rawvideo -i video.yuv \
       -f s16le -ar 32000 -ac 1 -i audio.pcm \
       -c:v libx264 -c:a aac -shortest output.mp4
```